Anthropic's Claude Science adoption roadmap advises identifying 2–3 champion groups in computational biology or bioinformatics during the foundation phase. Each should have a motivated lead who is already pushing on AI, and work that is analysis-heavy and standard-shape. The roadmap reports that the early-access pattern at Anthropic is that wet-lab scientists and PIs (principal investigators) follow quickly once they see a colleague run an analysis they could not have run themselves.